**Q: I keep pasting query results from Postgres into Claude Code. Can it talk to the database directly, and could it wreck my tables if it does?**

It can connect directly through an MCP (Model Context Protocol) server, which gives Claude Code access to an outside tool or data source. DBHub, published as the `@bytebase/dbhub` package, is an MCP server that links Claude to a relational database such as PostgreSQL. You tell DBHub which database to use by passing a connection string in its `--dsn` argument.

To protect your tables, put a read-only database user in that connection string, so the queries Claude runs can't modify data. A string such as `postgresql://readonly:pass@prod.db.com:5432/analytics` follows that pattern, with a user named `readonly`.